**What can Claude see in my VS Code session now? And I assume it works the same for everyone, even with telemetry off?**

The second assumption is mistaken. As Anthropic's Claude changelog announced on December 13, 2026, the Claude VS Code extension lets you ask about two things. One is the recent commands you ran in the integrated terminal (the terminal built into VS Code), along with the output of those commands. The other is which files you have open in tabs. Neither lookup works everywhere: the feature is not available in some setups, and those include third-party providers and setups with telemetry turned off.